Priya is writing a Windows helper for a training company, and she wants it to notice when a screen goes up in a Zoom meeting. She does not know which file describes that event.

The SDK architecture guide in the Zoom plugin of the anthropics/knowledge-work-plugins repository points to one header. In the Zoom Windows Meeting SDK, screen share detection is defined in `meeting_sharing_interface.h`. Its event interface, the class whose callbacks the SDK invokes, is `IMeetingShareCtrlEvent`:

```cpp
class IMeetingShareCtrlEvent {
    virtual void onSharingStatus(SharingStatus status, unsigned int userId) = 0;
};
```

The `= 0` marks `onSharingStatus` as pure virtual, so Priya's own listener class has to supply the body. The callback receives two values: a `SharingStatus` and the user's ID as an `unsigned int`. Reading this header is step one of the guide's example.